The goal-setting prompt pattern in AI Fluency for Scientists (beta), a Claude Academy course, tells Claude four things: your role, your research area, your own goal and Claude's goal. One version, pasted into a chat on claude.ai, reads:

```
I'm a [your role] and my work focuses on [your research area]. My goal is to accelerate my work using AI. Your goal is to make me a step-by-step plan.
```

The bracketed placeholders are replaced with your own details.